When a lawyer has a privilege log to QA before production, or types "review the privilege log", "priv log" or "check privilege on these docs", the request matches one skill in Anthropic's claude-for-legal repository on GitHub. That skill settles only the obvious entries in a first pass and leaves every close call flagged for an attorney. It accepts either a log file or a document set. Its name is privilege-log-review, it sits in the litigation-legal plugin, and the command that runs it is `/privilege-log-review`.